The Claude Team plan for scientists allows from 1 to 25 seats per group. The plan is a discounted Claude Team subscription for verified academic and non-profit research groups, with Standard and Premium seat types. A verified principal investigator (PI) can fill the seats by adding group members such as postdocs, graduate students, and researchers, up to the limit of 25.